Keep the tool schema free of protected health information (PHI) and let such data travel only in prompts and responses. Those two make up message content, the part of a Claude API exchange that is protected under HIPAA safeguards, whereas tool schema definitions are off limits for PHI. Any HIPAA workload follows this rule when it marks tools with `strict: true`, the setting known as strict tool use.